A sales manager reading a Common Room activity report should get something actionable first, so Claude opens with a single such sentence before the table. The report names its time window, time zone and the teams it covers, and explains a metric where needed, for instance "sends count attempts, successful or not". Trends come with an offer of a chart, delivered as a chart or doc artifact when the client allows. Pipeline and meeting questions are handed to roi-attribution, because activity is not an outcome. These presentation rules belong to the Common Room plugin's manager-report skill.